The Claude-powered document engine at Alter Domus, a private markets fund administrator, processes more than 132,345 documents a month, according to Anthropic's customer case study. Of those, 74% are extracted with no human touch. The company's specialists review the rest, which consist of the exceptions, the discrepancies and the complex terms.